Small investment teams that want to work through very large document sets at the scale of a big institution, but have no technical specialists on staff, are the users that BlueFlame AI builds for. The company supplies them with enterprise-grade analysis powered by Claude. Anthropic's customer case study lists BlueFlame's industry as financial services, its size as small, its location as North America and its Anthropic product as the Claude Platform.